Marcus, an accountant, tries to use a skill that a colleague wrote for month-end reports, but Claude Desktop's security scan blocks it. He asks the administrator, Hana, whether there is any way to let this one through.

In a third-party (3P) deployment there is. Claude Desktop v20.24353.0 (2027-01-05) added `skillScanningAllowedFingerprints`, a setting that holds the fingerprints of skills and plugins that the security scan blocked and that the administrator allows.

The work is split between the two of them. Marcus copies the fingerprint from the blocked item and sends it to Hana. Hana reads the skill's files before she does anything else. If she is satisfied with what they contain, she adds the fingerprint to `skillScanningAllowedFingerprints`. A blocked plugin is handled the same way.